A senior employment attorney wants to check exactly what gets removed from a privileged memo before she lets her team circulate shorter versions of it. She opens the short instruction file for the summary command and finds only a few lines, with no templates.

The detail is kept elsewhere. In the `employment-legal` plugin of Anthropic's claude-for-legal repository, the `investigation-summary` skill tells Claude to load a reference skill called `internal-investigation` before doing substantive work. Its first instruction is to load that skill and run Mode 5, which is named Audience summary.

The detailed audience-stripping rules, which govern what is taken out for HR, leadership or outside counsel readers, live in `internal-investigation`, and so do the summary templates. The attorney should therefore read that reference skill to review the rules and templates behind `/employment-legal:investigation-summary`.